**Upgrading from Claude Sonnet 5 to Claude Sonnet 5.5**

*We run a chat product with tools and JSON responses on Claude Sonnet 5. Which prompting areas change on Claude Sonnet 5.5?*

Several listed differences touch your product directly: JSON output on reasoning tasks, tool use in chat, tool-call handling, and mid-turn user messages. They come from Anthropic's guide "Prompting Claude Sonnet 5.5", which compares the model with Claude Sonnet 5. The remaining differences are effort calibration, initiative and scope, running without up-front thinking, user-facing progress updates, verification on coding tasks, complex visual inputs, and safeguard refusals. In total the Sonnet 5.5 guide covers eleven areas, and it is the page to read before the general prompting techniques.